**Can new hires land in the right groups straight from their invite?** *I'm scripting Claude Enterprise invites and would love to skip a second step after people join. What does the key need?*

Yes, an invite can assign groups. The Enterprise Admin API key needs two scopes together: `write:members`, which creates and withdraws invites, and `write:rbac_groups`, which manages groups and their membership. One without the other isn't enough for assigning groups on an invite. This is the same pair that assigning the `managed` role requires.

If your script looks up groups or existing invites first, add `read:rbac_groups` and `read:members`, because these write scopes don't cover read endpoints.